**Q: Our company already puts Microsoft classification labels on documents and email. Has Anthropic done anything to make Claude work with those?**

Yes. On December 9, 2026, Anthropic announced that Claude Enterprise supports Microsoft Purview sensitivity labels (MIP). The purpose is to let a company apply the classification it already uses for files and email to how its employees use Claude. The support takes three forms: blocking labeled content in the Microsoft 365 connector and Claude for Microsoft 365, checking uploaded files with inference hooks, and seeing labels on uploaded files in the Compliance API. At the announcement, label blocking was generally available, while file checks and Compliance API label IDs were in beta, with availability varying by organization.